A script that writes museum audio-guide narration with `claude-opus-4-8` loops on a simple assumption: if the text is unfinished, read the token from the response and continue. It crashes one morning because an unfinished response has nothing to read.

The script uses Resumable Messages (beta on the Claude API, header `resumption-2026-10-08`), where certain stops come without a resumption token. Three paths remain:

- **Retry:** resend an earlier resuming request with its token and blocks, discarding later responses. This works only until that token expires, and server tools can run again.
- **Start again:** send the request without a token or the turn's blocks, and clear the turn's displayed output.
- **Ask Claude to continue:** add a `user` message after the complete blocks, preparing the turn first. Claude sees incomplete text only if it is copied into a `text` block ending the `assistant` message.

A full context window calls for shortening the conversation and starting again.